A product manager at an outdoor gear retailer has been asked to plan a support chatbot for both the website and the mobile apps, and she wants to know which problems her team will have to solve before she estimates the work. The Zoom plugin, a partner-built Claude plugin in the anthropics/knowledge-work-plugins GitHub repository, offers a ready outline. Its virtual-agent skill contains a high-level scenarios file that lays out five Zoom Virtual Agent scenarios:

1. Website campaign entry
2. Native mobile wrapper for Android and iOS
3. Bot-to-agent escalation
4. URL navigation governance
5. Knowledge-base sync pipeline

Her project touches every one. The site needs an entry point, the apps need a wrapper, stuck shoppers need a path to a human, links in the chat need rules, and the help articles need syncing. She can turn the five scenarios into five sections of her plan.